A QA lead notices that data saved in a generated app disappears when she switches browsers. She wants a checklist of likely causes drawn from a real post-mortem.

The CLAUDE.md of Anthropic's archived riv2025-long-horizon-coding-agent-demo lists three problems from the agent runs for issues #17 and #22. First, the frontend defaulted to localStorage because `VITE_API_URL`, its API address, was never set. Second, the agent never polled SSM deploy-state, the record holding the deployment status and API URL; CloudWatch showed zero log entries for "deploy", "ssm" or "apiUrl". Third, the deploy-infrastructure workflow failed 3 times because build steps were missing, which commit `4a8867c` fixed. Her symptom fits the first item, and searching the logs for those three words is how the second one showed up. The configuration dated 2026-02-26 names the model `us.anthropic.claude-opus-4-6-v1`.